**Session model overrides during a migration**

A session model override in Claude Managed Agents (beta) is a model that application code sets at the moment it creates a session, in place of the model on the agent definition. Code that uses an override needs its own change when moving to a new Claude model: set the new model and its settings in the override, in addition to updating the agent.